Turning on **Enabled by default** for Claude Code's Chrome integration has a cost: context usage goes up, because the browser tools and their instructions stay loaded. If you notice increased context consumption, turn the setting off and connect to the browser only when a task needs it. In the CLI, that means starting the session with the `--chrome` flag:

```bash
claude --chrome
```

In the VS Code extension, type `@browser` in the prompt box instead.